# Checklist: before the first PHI reaches the Claude API

Use this list if your workload sends protected health information (PHI), meaning individually identifiable health information, to the Claude API. HIPAA-ready access rests on a Business Associate Agreement (BAA) with Anthropic.

- [ ] **The agreement is in place.** When the BAA has to be negotiated or customized, start with the Anthropic sales team. Anthropic executes the BAA and enables HIPAA readiness for the organization.

- [ ] **Each feature has been checked.** The signed BAA is the official source of truth on coverage. Read it alongside the HIPAA Implementation Guide, which shows the covered features and gives detailed configuration and compliance requirements, and the feature eligibility table, which shows whether each listed feature is eligible for HIPAA readiness.

- [ ] **PHI appears only where it is allowed.** The PHI handling guidelines describe features that restrict its placement. JSON schema definitions for structured outputs, for example, must not contain PHI.

- [ ] **Successful test calls weren't counted as evidence.** A request can succeed without being covered by the BAA.

- [ ] **The workspace doesn't use EFS.** Enterprise Frontier Safeguards lets qualifying organizations use Covered Models, such as Claude Fable 5.1, under EFS ZDR (zero data retention, in beta). PHI must not go to a workspace that uses it.

- [ ] **The workspace's retention matches the BAA.** If your BAA covers PHI only when you use ZDR, a workspace with 30-day retention must not carry PHI.

- [ ] **Models that require 30-day retention have a suitable organization.** Ask Anthropic support or your account team about a separate HIPAA-ready organization, and hold back PHI until they confirm it's ready.